An experimental Claude capability caught the eye of a developer building a comic-book lettering assistant. The app can talk to Claude Platform on AWS or to Amazon Bedrock `bedrock-mantle`, and since both accept the same opt-in header, the developer expects the same set of experiments on each.

The header name matches, but availability differs. On Claude Platform on AWS, beta features pass through when requested with `anthropic-beta` headers, subject to some feature limitations. On `bedrock-mantle`, the `anthropic-beta` header reaches only the beta features that Amazon Bedrock supports.

The third route changes the mechanism as well. Amazon Bedrock `bedrock-runtime` also offers just the betas that Bedrock supports, and they are requested in the InvokeModel request body through the `anthropic_beta` field, spelled with an underscore. Before relying on the capability, the developer should check it against Bedrock's supported betas or against the feature limitations of Claude Platform on AWS.